"What numbers can I put in front of finance?" asks an engineering director who wants budget for an AI assistant in her team's chat channels. She needs measured results from a real company.

Anthropic's case study on Carvana, the online car retailer, reported two. Alerts in Carvana's retail science Slack channel fell by 56% after Claude Tag, which works inside Slack, began resolving the root causes behind them. The count dropped because teams addressed recurring causes instead of clearing the same alerts repeatedly. Separately, Carvana's wholesale platform team got answers 65% faster in issue and alert triage, because Claude Tag checked tickets and code itself, work an engineer previously searched through more manually. The director should keep each figure tied to its team: 56% belongs to the retail science channel, and 65% to wholesale platform triage.